**`unsupported_request_behavior`**

`unsupported_request_behavior` is set when creating the SDK thread helper for Claude API message threads (beta). With the value `continue_unthreaded`, the helper carries on without the `thread` parameter after a `thread_unsupported_request` error. Otherwise that error reaches your code, as `thread_fingerprint_mismatch` does.

| Language | Option | Value |
| --- | --- | --- |
| Python | `unsupported_request_behavior` | `continue_unthreaded` |
| TypeScript, PHP | `unsupportedRequestBehavior` | `continue_unthreaded` |
| Ruby | `unsupported_request_behavior` | `:continue_unthreaded` |
| Java | `unsupportedRequestBehavior` | `CONTINUE_UNTHREADED` |
| C# | `UnsupportedRequestBehavior` | `ContinueUnthreaded` |
| Go | `UnsupportedRequestBehavior` | `BetaMessageThreadUnsupportedRequestBehaviorContinueUnthreaded` |